login-setup is a skill in the Xsolla AI Toolkit, a plugin in the Claude marketplace on claude.com. It integrates Xsolla Login, also known as NewID, which is the player identity layer. Xsolla Login issues JWTs (JSON Web Tokens) for the Store, Pay Station, webhooks and the partner's own backend. Publisher Account configuration is among the topics that the skill covers.